A person's plugin in Claude Code might add a tool whose name imitates an organization's tool without the `mcp__` prefix, by running the words together as in the illustrative name `McpCorpExport`. Such an addition is removed from the session's tool pool, as is any addition that matches a name on the organization's listing apart from letter case or word joining. The joined-words reading never applies to `mcp__` names: in the example `mcp__corp_tools__x`, that comparison does not attribute the tool to `corp`. The component doing this filtering is the `tool.list` hook of the built-in sec-default mod.